**I'm writing onboarding notes for two teams: one calls the Claude API, the other uses Claude via a cloud platform. Can "create a key in the Claude Console" be the shared first step?**

Split the instructions. The Claude Console procedure (sign in, open `platform.claude.com/keys/api-keys`, click **Create key**, copy the result) creates a Developer API key, and those steps are for the Claude API. They suit your first team, who can then set the key in `ANTHROPIC_API_KEY`. The second team should follow the authentication steps of the cloud platform through which they use Claude instead, so point their notes to that platform's procedure.